**Billing and error details for `errored` batch requests**

*Chatty question, sorry: about 200 items in last night's Claude Message Batch came back `errored`. Did I pay for those, and where do I look to find out what broke?*

You aren't billed for them. In the Message Batches API, an `errored` result means the request ran into an error and no message was created. Possible causes include an invalid request and an internal server error.

The details are in that result's `result.error` field, which is set to the standard error shape. Validation of each request's `params` happens asynchronously, and validation errors come back only when the whole batch has ended. Trying your request shape against the Messages API first lets you check your input sooner.